**I need bioRxiv preprints plus UniProt and Ensembl entries. One Claude Science plugin or two?**

Two, both in the **Claude Science: Life sciences** set in Claude. bioRxiv is covered by the Biomedical literature plugin, which also covers PubMed.

UniProt and Ensembl belong to the Gene and protein lookup plugin. Its full coverage is Alliance of Genome Resources, Antibody Registry, Ensembl, Ensembl BioMart, Europe PMC, Human Protein Atlas, InterPro, MyGene.info, Ontology Lookup Service, QuickGO, and UniProt. One placement is easy to miss: Europe PMC is listed under Gene and protein lookup, not under Biomedical literature.